For a Slack Connect channel, meaning one shared with another organization, Claude Tag can complete setup even where Claude is off and Claude Tag read-only mode is on. The trigger is adding Claude to the channel when Claude can't confirm that a full member of your organization did the adding. The channel then stores `restrict` as its guest policy. Read-only mode limits manual changes in claude.ai and Slack and accompanies the beta Claude Tag API for Claude Enterprise organizations.